A local test that lets Claude call a private MCP server needs two containers for the tunnel and one for the server. The quickstart for MCP tunnels, a research preview on Claude Platform, defines them as Docker Compose services. The proxy is the service `mcp-proxy`, its partner is `cloudflared`, and the pair is known as the tunnel stack. The sample server next to them is `hello-mcp`. All three have `restart: unless-stopped` in their definitions.